**What is Hookify, and do I need to be a programmer to use it?**

Hookify is a plugin in the Claude marketplace, listed under the Claude settings category and published by a developer in the Verified tier. Its purpose is to let you set up custom behavioral guardrails for Claude, meaning rules that catch behaviors you don't want. Those guardrails live in simple markdown files, so you don't have to write any code to create them. The marketplace listing describes the plugin this way: "Easily create hooks to prevent unwanted behaviors by analyzing conversation patterns". Typical targets for a Hookify rule include dangerous bash commands, debug code left in production files, and hardcoded credentials.